**Dependencies of the example DOCX skill**

The example DOCX skill in Anthropic's November 19, 2025 article "How to create Skills" lists five required dependencies, to be installed if they are not available. They are pandoc for text extraction, docx for creating new documents, LibreOffice for PDF conversion, Poppler for `pdftoppm` to convert PDF to images, and defusedxml for secure XML parsing. The install commands, in that order, are:

```bash
sudo apt-get install pandoc
npm install -g docx
sudo apt-get install libreoffice
sudo apt-get install poppler-utils
pip install defusedxml
```